**The team-chat decision checklist in the Zoom plugin**

The decision checklist in the team-chat skill of the partner-built Zoom plugin for Claude has two entries. It says to use the Chatbot API if you need to post to a channel "as a bot" and handle slash command interactions. It says to use the Team Chat API if you need to post "as the user" and respect the user's channel membership.